**What a VPC Service Controls perimeter must allow for EFS**

Access through the perimeter is a requirement when VPC Service Controls surround a platform's Enterprise Frontier Safeguards (EFS) setup on Claude Models on Google Cloud (Google managed), where EFS is in beta. The identities to permit are the EFS service accounts. To collect them, a platform looks at the project-linking commands, at the commands granting access to its key, and at the Terraform module, where the file to open is `cms-setup/accounts.tf`.